The copier at a middle school has a line every morning, and a sixth-grade English teacher needs to know how much paper a three-level version of tomorrow's lesson could take.

If the materials come from the `k12-lesson-differentiation` skill, published in Anthropic's GitHub repository anthropics/k12-teacher-skills, there are fixed ceilings. For ELA (English language arts) lessons, the reference file `references/ela.md` limits the teacher document, which is the differentiation plan, to a maximum of 3 pages. Each student material is limited to a maximum of 2 pages.

The skill's output structure is one teacher-facing plan covering all levels plus three student-only materials, with the ids `worksheet_group_a`, `worksheet_group_b` and `worksheet_group_c`. So the teacher can plan for up to 3 pages for himself and up to 2 pages for each student, whichever group that student is in.